**I set computerUseEnabled to false for Claude Duet for Mac, thinking that would cut Claude off from everything on the machine. Why can it still read files in someone's folders?**

That key covers only one of the two features. In the Claude Duet for Mac configuration profile (preference domain `com.anthropic.aibo.macOS`), `computerUseEnabled` set to `false` turns off computer use, the beta feature in which Claude sees, clicks, and types in apps a member allows. It doesn't turn off folders, the feature that lets Claude search and read files in folders added under Settings > This Mac. What you're seeing is the expected result. As with every key in this profile, the value counts only when the profile enforces it.